**When custom attributes go missing or IDs need exact digits**

If every custom attribute disappears from the telemetry that Claude Desktop on third-party (3P) sends to your collector, look for an unquoted number or boolean and check the app version. Releases earlier than 20.10192.0 drop the whole set when they meet one entry like `{"cost.center": 4711}`. Version 20.10192.0 and later accept unquoted numbers, `true` and `false`. An identifier that starts with zeros or runs past 15 digits should still be a quoted string so that its digits are preserved. These rules apply to the `otlpResourceAttributes` key.